A custom subagent in Claude Code can declare its own permission mode: `default`, `acceptEdits`, `auto`, `dontAsk`, `bypassPermissions` or `plan`. Writing `manual` also works and means the same as `default`. The place to put the value is the `permissionMode` field in the subagent file's YAML frontmatter. One exception applies: if the subagent is loaded from a plugin, Claude Code ignores `permissionMode`. To make it apply, copy the agent file into `.claude/agents/` or `~/.claude/agents/`.